OCSF 1.7.0 and OCSF 1.9.0, later versions of the Open Cybersecurity Schema Framework, treat some attributes differently from 1.6.0, the version used in Anthropic's mapping of Compliance API Security posture activities. In 1.7.0, `metadata.uid` identifies the OCSF event itself, and the identifier from the originating system goes in `metadata.original_event_uid`. Version 1.9.0 deprecates `actor.app_name` in favor of `actor.application`. Check attributes such as these whenever you validate against a version other than 1.6.0.